A systems administrator at a university library, Marek, has been asked to set up a server of the library's own design that outside MCP clients can connect to. He is browsing the Claude marketplace on claude.com and wants to know which entry addresses that job.

The Tines plugin does, going by its description. Its Claude marketplace listing states the purpose in one sentence: "Build custom MCP servers securely in Tines." The word "custom" matches Marek's assignment, since he needs a server built for his own case, and the building takes place in Tines itself. The word "securely" is the listing's claim. An MCP server is the side that MCP clients connect to, and the listing says that items connected in Tines can be made accessible to external MCP clients. To begin, Marek would use "Add to Claude" on the listing.